While wiring up an alert for a podcast-transcription service, a developer tries to fetch the cases that Anthropic sends for review and gets an error back. He can't tell whether he pasted the credential badly or his company lacks the feature.

For the Safety Cases API (beta, part of the Compliance API) on Claude Platform, a short sequence separates the two. A 401, 403, or 404 when listing Safety Cases means that the Console Admin API key can't list them. He first checks that the whole key was sent. Next he creates another Console Admin API key as an organization admin and tries again, since a key created before the API was available never gains access.

If the new key gets a 403 or 404, the Safety Cases API isn't available to his organization. A 200, even with an empty list, means that the key works.